# Timeline: the life of a Claude Managed Agents session

A Claude Managed Agents session acts as a state machine with four statuses (`idle`, `running`, `rescheduling`, `terminated`), and session events report each move.

**Creation.** A session made without `initial_events` begins `idle`, the status for waiting on input or a tool confirmation. The sandbox is created, and a 30-day retention clock for its state starts.

**Work.** An event moves it to `running`, announced by `session.status_running`. A transient retry puts it in `rescheduling` (`session.status_rescheduled`). Problems surface as `session.error`, which holds a typed `error` and a `retry_status`, and changes to the session as `session.updated`. Multiagent sessions also emit `session.thread_*` events.

**Pause or completion.** `session.usage` is emitted, then `session.status_idle` with a `stop_reason` such as `end_turn`, `requires_action` or `budget_reached`. Finishing the work leads here, not to `terminated`. On idle the sandbox is checkpointed, including its filesystem, installed packages and files.

**Resumption.** Sending a `user.message` picks the session up again.

**Day 30.** Sandbox state is kept 30 days from sandbox creation, and activity does not extend that period. A session resumed later starts from a fresh sandbox, although conversation history remains until deleted. Anything that matters should therefore be written to outputs.

**End.** `terminated` (`session.status_terminated`) follows an unrecoverable error or archiving. Archiving preserves history and blocks new events. Deleting (`session.deleted`) removes the record, the events and the sandbox. A `running` session allows neither operation. Memory stores, vaults, skills, environments, agents and files you uploaded outlast a deletion, while files the session produced are deleted with it and need downloading beforehand.